**Narrowing and paging rate limit lists**

Claude Platform's Rate Limits API, part of the Admin API, has two list endpoints. One reports an organization's limits, and the other reports a single workspace's. Both return entries in `data`, and both share two ways to shape the result: a category filter and pagination.

The filter is the optional `group_type` query parameter, which keeps a single category of rate limit group. This Python SDK example prints web search limits:

```python
client = anthropic.Anthropic()

rate_limits = client.organization.rate_limits.list(group_type="web_search")

# Automatically fetches more pages as needed.
for entry in rate_limits:
    print(entry.group.type, entry.models)
    for limit in entry.limits:
        print(f"  {limit.type}: {limit.value}")
```

Six values are valid, but only `model_group`, `batch` and `web_search` can return entries. The others, `token_count`, `files` and `skills`, are accepted and yield an empty `data` list. Neither endpoint reports limits for the Token Counting API, the Files API or the Skills API.

Pagination uses two optional query parameters, `limit` and `page`, along with a response field, `next_page`. A request without `limit` receives all remaining entries at once, and its `next_page` is `null`. A request may instead set `limit` anywhere from 1 to 1,000. When that cap leaves entries unreturned, `next_page` carries a cursor, a value that marks where the list continues. The client sends the cursor back as `page` and repeats the filters from the first request. A listing that began with `group_type=model_group` keeps that parameter on every follow-up call.

The Python loop above handles paging during iteration. A client that makes its own HTTP requests should loop on `next_page` so that it collects every entry.